An Owner who wants step-by-step help standing up a Claude Code self-hosted environment, a public beta on Team and Enterprise plans, can get it from a single command. An interactive session guides the creation of the environment in the admin UI, launches a local runner (the process that executes cloud sessions), verifies its registration and saves a cheat sheet at `./runner-setup/CHEAT-SHEET.md`. Version 2.1.224 or later is required; older releases treat the words as a prompt and start a Claude session. The command for this guided setup is:

```bash
claude self-hosted-runner setup
```